Claude's sensitivity label blocking lets an organization pick which Microsoft Purview sensitivity labels to block. Claude then won't read files and email with those labels, on a best-effort basis. The block covers two places. One is the Microsoft 365 connector. The other is Claude for Word, Excel, PowerPoint, and Outlook, where it holds when members sign in with an account in the organization's Claude organization.